# Design note: the TLS layer for a self-hosted Claude Managed Agents server

**Context.** On Kubernetes, the `cma-server` Helm chart runs two self-hosted Claude Managed Agents servers behind the `cma-server` Service. The server speaks plain HTTP on port 8400, and applications send the server API key with their requests.

**Decision.** A load balancer or ingress that terminates TLS goes in front of the Service before any client outside the cluster connects.

**Requirements for the proxy.**

| Area | Requirement |
| --- | --- |
| Paths and headers | Forwarded unchanged |
| Responses | Unbuffered and never cached |
| Retries | A `POST` that a server already accepted is never sent again |
| Request body size | Up to 32 MiB accepted, with higher upload limits if the Files API is used |
| Default read timeout | 2 minutes |
| Read timeout for Git requests | 10 minutes, on paths matching `^/cma-[a-z]+/git/` |
| Backend selection | Ready servers only |

**Readiness depends on the routing.** When the proxy sends traffic through the `cma-server` Service, the Service already limits it to servers that are ready. A load balancer that addresses the pods directly has to do that job itself. It probes `/cma-server/readyz` on every pod and skips any pod that answers `503`.

**Acceptance check.** From a machine outside the cluster, request the health path over HTTPS:

```bash
curl -s https://<host>/cma-server/healthz
```

The expected body is `{"status":"ok"}`. The two paths have separate uses here: `/cma-server/healthz` is the outside check of the TLS setup, and `/cma-server/readyz` is the per-pod probe that decides where traffic goes.